**Detecting a retry caused by missing response headers in Claude Code**

Some API attempts fail because response headers never arrive in time. A consumer of the `claude -p --output-format stream-json` output can recognize this case and read two durations: the time the failed attempt spent waiting (`waited_ms`) and the time the retry is going to wait (`retry_wait_ms`). Both sit in the `no_response` object of the `system/api_retry` event. The object is absent for other failures, and it needs Claude Code v2.1.261 or newer.